"Log in" in the Claude for Microsoft 365 add-in isn't limited to the admin's organization. A member who selects it can sign in with another paid Claude account or organization, whether sign-in is on or off in the Enterprise Admin Console. With a personal plan, for example, the add-in sends prompts and document content to Anthropic, and the organization's console settings don't apply. Tenant restrictions can block such sign-ins, but only for traffic that passes through the organization's proxy.